**One workbook, one tab per entity**

On-hand stock broken out by part and location lives on an `inventory` tab instead of appearing as one total on `parts`. An `ncrs` tab exists if a nonconformance (NCR) export was read, and `routings` and `operation_actuals` tabs exist if those sources do. This tab-per-input-entity shape is what is promised, as fixed in `../../shared/contracts/consolidated-dataset.md`, whereas the XLSX format is described as "the v1 writer, not a commitment." The queryable workbook built this way is the consolidated dataset from `data-consolidate`, a skill in Claude for Manufacturing.